**Q: Custom skills stay private to my organization, so it's fine to paste an API key into one of the skill's scripts, isn't it?**

No. Custom skills for Claude do remain private to your organization, but the Claude Cookbook's security guidance is unconditional on this point: never hardcode credentials such as API keys in a skill. It adds a second rule, that sensitive data should not be included in skill files.

Both rules concern what you write into the skill's folder, so look through SKILL.md, anything in `scripts/`, `REFERENCE.md` and `assets/` before uploading. Since the Cookbook also recommends tracking skill changes in Git, it is worth doing that check before committing as well.